`beta:` marks six groups of resources in `ant`, the Anthropic CLI for the Claude API: agents, sessions, environments, deployments, vaults and memory stores. All six are beta resources. For any command written with this prefix, the CLI attaches the matching `anthropic-beta` request header on its own.

```sh
ant beta:agents list --format json
```

Don't add the header yourself. The one exception is a deliberate override, which is done with the flag `--beta <header>`.